**Q: Writing unit tests for the failure paths around `client.messages.parse()`. What behaviours do I need to simulate for bad structured output?**

Two, and they look different. In the Python and TypeScript Claude SDKs, `messages.parse()` raises an error when the JSON was cut short. When `content` is empty, `parsed_output` is null instead.

One test should therefore expect an error from the call, and another should confirm that your code checks `parsed_output` before reading fields from it. Both situations can arise on Claude Opus 5.6 and Claude Sonnet 5.6 with `stop_reason: "schema_enforcement_failed"`, where the content can be empty or the JSON cut short. Such a response should be discarded.